During auction week at a flower wholesaler, buyers message their agents nonstop. A price-roundup agent set for every ten minutes arrives late, and where the team expected three roundups, it got one.

Self-hosted Claude Managed Agents puts people first. When every server is busy, a run from a scheduled deployment waits so that people's messages go ahead of it. The wait lasts up to 30 minutes, and then the run starts. If the schedule comes due several times during that wait, the server runs it just once, which explains the single roundup.

An occasional delay needs no action. If busy servers hold up runs often, there are two remedies: add a server, or raise `scheduler.max_concurrent_turns`. To see which runs were skipped, search the server's log for `skipped a deployment's scheduled runs`.